**The framed site is declared, but the view loads things too**

Hana develops an MCP App for a regional museum. Its view, one rendered instance of the app's UI in Claude, frames the museum's exhibit-map website. Around that frame, the view's own code fetches opening hours and shows thumbnail images. She declared the map's origin in `frameDomains` and is about to add the image and data hosts to the same list.

Those hosts belong elsewhere. `frameDomains` is for embedded sites, the websites that a view loads in an `<iframe>`. For the requests and assets that the view itself loads, Hana declares the other `_meta.ui.csp` fields. A short `frameDomains` list matters on a custom connector, one that a user adds by URL: if Claude's own check refuses a single origin, the whole view doesn't open, and the list should stay short and stable.